# Questions and answers: building a Claude Messages API request body

**How is a tool declared?**
In a `POST /v1/messages` request, a tool can be an object in the `tools` array with a `name` and an `input_schema`:

```json
{
  "name": "name",
  "input_schema": {
    "type": "object",
    "properties": {
      "location": {
        "description": "The city and state, e.g. San Francisco, CA",
        "type": "string"
      },
      "unit": {
        "description": "Unit for the output - one of (celsius, fahrenheit)",
        "type": "string"
      }
    },
    "required": ["location"]
  }
}
```

The schema has two string properties, and only `location` is required.

**What if the JSON schemas in a request cannot be compiled?**
The API returns HTTP 429, and `error.details.error_code` in the response body is `schema_compilation_rate_limit_exceeded`. The usual cause is that the organization reached its schema compilation limit. Resend the request once the time in the `retry-after` header has passed.

**Why was an image or document given by URL rejected with HTTP 403?**
If the code is `organization_media_urls_disabled`, an admin of the organization turned off URL sources in the Console. The request therefore cannot give images or documents by URL.

**Does compressing the body get around the request size limit?**
It does not. A compressed body that exceeds the limit after decoding produces HTTP 413 with `request_body_too_large_after_decoding`.

**A request that continues from `previous_message_id` returned HTTP 404. What now?**
The code `thread_not_found` means the API found no usable Thread state for that earlier response. Start a new Thread by sending the whole conversation again with `thread: {"type": "create"}`.